**Design note: fire risk assessment from satellite imagery with Claude on Amazon Bedrock**

**Goal.** An insurance company wants fire risk evaluations without sending an inspector to each property. Claude's vision capabilities accept images inside messages and cover visual tasks from document analysis to automated assessments, so high-resolution satellite imagery of a property can serve as the input.

**Factors to evaluate.**

- Dense, close-packed trees near the residence
- Difficult access routes for emergency vehicles
- Branches overhanging the residence
- Overall tree density and spacing

**Message shape.** The Python code opens the file in binary mode and puts the bytes in an image part, of the form `{"image": {"format": "png", "source": {"bytes": image_bytes}}}`. A text part carrying the prompt goes next to it in the same user message. `add_user_message` and `chat` are helper functions from the examples in the Claude Academy course "Claude with Amazon Bedrock": the first adds the user message and the second sends the conversation. The prompt text is a short illustration.

```python
prompt = """Assess the fire risk of this property in steps:
1. Look for dense, close-packed trees near the residence.
2. Examine access routes for emergency vehicles.
3. Check for branches overhanging the residence.
4. Describe overall tree density and spacing."""

with open('./images/prop7.png', 'rb') as f:
    image_bytes = f.read()

messages = []

add_user_message(messages, [
    {"image": {"format": "png", "source": {"bytes": image_bytes}}},
    {"text": prompt}
])

response = chat(messages)
```

**Prompt decision.** A bare request for an assessment was rejected. Complex visual analysis succeeds through a detailed, structured prompt that leads Claude through specific analysis steps, so each risk factor gets a step of its own.